# Anatomy of the MCP chatbot in "Claude with Google Cloud's Vertex AI"

The Claude Academy course "Claude with Google Cloud's Vertex AI" teaches the Model Context Protocol (MCP) through a hands-on build. The project is a chatbot that runs on the command line (a CLI), written in Python. A user types requests in natural language, and the chatbot works with a collection of documents on the user's behalf. Its purpose is to show how an MCP client and an MCP server cooperate, so that the learner gains practical experience with both sides of the MCP architecture.

Two main components make up the system. The first is the MCP client, which handles interactions with the user and communicates with Claude. The second is the MCP server, which supplies the tools for reading documents and for updating them.

The word "server" covers two different things in this architecture, and the two are easy to confuse. One is the application's own server, and the MCP client lives inside it. The other is the MCP server, a separate component. Communication between the MCP client and the MCP server runs in both directions.

Claude receives exactly two tools from the MCP server in this project:

1. A tool that reads the contents of a document.
2. A tool that updates the contents of a document.

In the finished chatbot, a question about what a document says calls for the first tool, and a request to change its text calls for the second. Both tools belong to the MCP server, while the conversation with the user and with Claude is the job of the MCP client.